**Numeric comparisons in Notion filters**

Selecting Notion rows above or below a threshold relies on four comparisons in the API: `greater_than`, `less_than`, `greater_than_or_equal_to` and `less_than_or_equal_to`. Alongside them are `equals` and `does_not_equal` for exact values, plus `is_empty` and `is_not_empty`. Anthropic's notion-api skill in the claude-tag-plugins repository lists these eight as the conditions of the `number` property. Number conditions also serve a second type, which pairs a prefix with a number as `{prefix, number}` and is called `unique_id`.